Granularity guidance in the `Workflow` tool description tells `claude-opus-5-6` how to size a fan-out in Anthropic's Python orchestration mode example for the Claude API. `Workflow` is the custom tool that runs subtasks as parallel agents. The guidance covers both the scope of each subtask and the total count:

```python
"Granularity: scope each subtask to a distinct concern, component, or question rather "
"than per line or per file section. Scale the count to what the user asked for: a "
"focused review of a module of a few hundred lines rarely needs more than about ten "
"subtasks; a broad audit of a large codebase can justify more.\n\n"
```